**One late reply fails, another looks fine**

An auction house's cataloging app sometimes replies slowly: lookups in an old sales database take a while, and specialists approve actions between appointments. Late lookups produce errors, while late approvals show a green check even when nothing happened.

Claude Managed Agents (beta) treats the two kinds differently for threads of a workflow run, the execution of an agent-written program that runs many agents. Once the server has archived a thread, a tool result for one of its calls has no effect and can return 400. A tool confirmation that comes too late returns 200, and that status doesn't mean the tool ran.

On a 400 for a tool result, the app should find the call's thread in the session's thread list. If its status is `terminated`, the result was too late and can be dropped. The green check shouldn't depend on the confirmation's 200.